**Q: Hi! I'm putting together my first tests for a Claude API assistant that can decline requests, call tools or hand off to a person. So far each test checks that it does those things. Am I missing something?**

You have half of the set. Refusals, tool use and escalation each need coverage in both directions: cases where the behavior should happen and cases where it should not. Pair a request that ought to be declined with one that ought to be answered, a task that needs a tool with one that doesn't, and an issue for a human with one the assistant can settle alone. One-sided evals produce one-sided optimization, so tuning on your current tests would reward always refusing, always calling tools or always escalating.